An engineer at a hardware startup wants a gentler filter for Claude chats. Whenever someone types an unannounced product's codename, her service would swap in a placeholder and let the message continue. She drafts a response that returns the cleaned text.

Inference hooks can't do that. In this Claude Enterprise feature, the organization's AI security server receives the transcript before inference and returns one of two verdicts, allow or deny. Rewriting a prompt is not supported, and neither is redacting it.

Her service can let a request through:

```json
{"action": "allow"}
```

It can also deny the request and explain why in the verdict's `deny_reason` field, which the user sees in the blocked-by-policy message. A reason that asks the user to remove the codename leaves the edit to the person, who must take it out of what the app sends next.